`anthropic_workspace_member`, the Anthropic Terraform provider's resource for a user's membership in a Workspace, supports import through the `terraform import` command. The import ID has two parts joined by a slash: the workspace ID comes first and the user ID comes second. In the command below, `example_workspace_member` is the name of the resource block, and the angle-bracketed placeholders stand for the real IDs.

```shell
terraform import anthropic_workspace_member.example_workspace_member '<workspace_id>/<user_id>'
```